Regulatory and compliance readiness is one of the dimensions in Anthropic's Life Sciences AI Adoption Index, which organizations use to assess themselves before their first AI pilots. A Building foundation score (1–2) means reactive, manual controls and AI outputs that are not audit-ready. Growing capability (3–4) means an established validation program, regular audits and basic 21 CFR Part 11 compliance. Transformation ready (5–6) means proactive controls, automated audit trails and AI outputs validated for submission.